**Can a fallback credit retry make me pay for server tools a second time?**

Yes, in `best_effort` mode. With fallback credit, the Claude API beta for retrying a refused request on another model, some tokens must continue the response: server tools ran before the refusal, and the retry is expected to carry the refused `content` as an added assistant message so the new model picks up from it.

If your retry doesn't continue the response, the redemption mode decides what happens. In `strict` mode, the API returns a 400 error. In `best_effort` mode, it serves the retry, which means the server tools run again and are billed again. To avoid that in either mode, add the refused `content` to the retry before sending it.